The NumbersGame Ramp plugin, which lets accounting firms read clients' Ramp businesses in Claude, has two prerequisites stated on its Claude marketplace listing. First, the firm needs a Numbers Game account in which the Ramp integration is switched on. Second, a Ramp business has to be connected to a company. Both conditions are required for the plugin to be used.